**An action that clears more than the incomplete sessions**

Project folders on the computer, and sessions that a user started inside imported projects, outlast the removal of an import in Claude Desktop on third-party (3P). Much else is permanently lost: every session from that import along with later additions, its designs and slide decks along with edits, and the projects it created, except that version 20.24353.0 or later spares a project where the user began a session. This is the effect of clicking **Remove** beside an entry in **Import history**, found in **Settings > Import & export**.